`effective.list`, under `client.beta.organization.spend_limits` in the Python SDK, reads the effective spend limits of several Claude Enterprise members when given a `user_ids` list. An effective limit is the cap that applies to the member. The loop below verifies that `scope.type` equals `"user"` before touching `scope.user_id`. It also writes `effective_limit.amount or "unlimited"` so that a null cap prints as a readable word. The call needs the `read:spend_limits` scope.

```python
import anthropic

client = anthropic.Anthropic()

effective_limits = client.beta.organization.spend_limits.effective.list(
    user_ids=["user_01AbCdEfGh", "user_01JkLmNoPq"], limit=100
)

for effective_limit in effective_limits:
    scope = effective_limit.scope
    if scope.type == "user":
        amount = effective_limit.amount or "unlimited"
        print(f"{scope.user_id}: {effective_limit.period_to_date_spend} of {amount}")
```